`GetMeetingAICompanionController()` is the getter on `IMeetingService` that leads to AI Companion features in the Zoom Windows Meeting SDK. It returns `IMeetingAICompanionController`, which has helpers of its own one level down. According to the Zoom plugin's hierarchy guide in Anthropic's knowledge-work-plugins repository, `GetMeetingAICompanionSmartSummaryHelper()` on that controller gives AI Smart Summary, and `GetMeetingAICompanionQueryHelper()` gives AI Query.